A university's IT team on a Claude Enterprise plan is designing an internal admin portal for plugins, and the developer sketching its navigation wants one tab for each kind of object the backend can handle.

The portal would sit on the Plugins API, which exposes 18 endpoints across five resources, and those resources make a natural tab list:

- **Plugins** (5 endpoints): list, upload, look up, choose the served version, delete.
- **Plugin versions** (4): list history, upload, look up, download files.
- **Installation settings** (3): read, set, or remove who can use an organization-owned plugin.
- **Shares** (1): read who a member has shared their own plugin with.
- **Plugin marketplaces** (5): list, look up, set the default installation setting, and two checks of content before connecting.

All paths begin with `/v1/organizations/`, and calls need an Enterprise Admin API key.